Endgame is a plugin listed in the Claude marketplace at claude.com/marketplace/plugins/endgame. It lets users draw on the customer and prospect context they have in Endgame while working in Claude. According to its listing, that context can be used to prepare for meetings, write follow-ups, review pipeline and calls, map stakeholders and summarize customer evidence, and the listing adds "and more" after those tasks.